A developer of a Claude-based subtitle translator restarted her test run twice. One clip now shows two entries in the error log and also a successful scored result, and she wonders whether to clear the log on each restart.

She should leave it alone. In a Claude app eval, the errors sidecar, `errors.jsonl`, records attempts that failed before producing a scorable output, and it is append-only across resumes. A `(case, rep)` pair, meaning one test input and one repetition of it, appears there once per failed attempt. Two failed attempts on the clip produce two lines.

The outcome that counts comes from `results.jsonl`. A later success written there supersedes the error rows for the same `(case, rep)`, so the clip is a success and its two earlier lines remain as history.